**Q: In one-shot mode my agent launches background subagents, and the final result arrives only after a wait. Are the cost and usage numbers on it from when the main turn ended, or from when I receive it?**

On Claude Agent SDK for TypeScript 0.3.239 and later, they are from the moment the result is released. That version changed a result held back for background subagents in one-shot mode to report `total_cost_usd`, `duration_api_ms` and `modelUsage` as of its release. Earlier versions reported the snapshot taken at the end of the turn. If you compare logs from before and after 0.3.239, remember that these three fields on held-back results were captured at different points.